Picking up a local Claude Code session from a phone or browser isn't possible in a Claude Enterprise organization that has applied the HIPAA configuration, because Claude Code Remote Control is not available there. Cloud sessions and cloud scheduled tasks can't use a linked computer's files, apps or browser either, as that feature, Computer access, is off. Background tasks through the Cowork agent called Dispatch are unavailable too, along with session sharing links. An Owner has no setting that enables any of the four while the configuration is applied.